**Q: Scripting Claude Code plugin setup. Any machine-readable output?**

Yes. Claude Code 2.1.268 added a `--json` option to five plugin subcommands: `claude plugin install`, `uninstall`, `update`, `enable` and `disable`. It also extended two commands that produce JSON:

```bash
claude plugin list --json
claude auth status --json
```

Each row returned by `claude plugin list --json` gained `errorDetails` and `noteDetails` fields. The output of `claude auth status --json` gained `configDirectory`. A script can therefore change plugins, list them and check authentication status while reading JSON from each of those commands.